While reviewing the proxy that carries Claude for M365 Office add-in traffic, a platform engineer named Dana sees that its container was restarted from LiteLLM's `latest` Docker tag on October 21, 2026. She considers simply upgrading and moving on.

That isn't enough. For part of that day, LiteLLM's Docker images tagged `v1.107.0`, `latest`, `main-latest`, and `main-stable` pointed to a compromised image. Separately, LiteLLM PyPI versions 1.82.7, 1.82.8, and 1.107.0 contained credential-stealing malware and must not be installed.

A system that installed one of those versions, or pulled or started one of those images that day, should be treated as compromised. Before running anything else on it, Dana follows LiteLLM's steps for the relevant incident, which include rotating every credential the system could reach. They are at https://docs.litellm.ai/blog/security-incident-oct-21-2026 for October 2026 and https://docs.litellm.ai/blog/security-update-march-2026 for March 2026.